**We're moving to named profiles in `ant`. Our gateway address lives in `ANTHROPIC_BASE_URL` today. Will that carry over?**

Not when you pass `--profile`, the `ant` CLI flag that selects a named profile for a command. Requests made with it ignore `ANTHROPIC_BASE_URL`, and they also ignore any `Authorization` or `X-Api-Key` line in `ANTHROPIC_CUSTOM_HEADERS`. The exception is when you pipe a key or token to the command.

Name the proxy or gateway in one of two other places: the profile's `base_url`, or the `--base-url` flag, which overrides the API base URL:

```bash
ant models list --profile staging --base-url https://gateway.example.com
```

Adding `--debug` prints the HTTP request to stderr, so you can check the host and headers that the command used.